A podcast producer has agreed with Claude on changes to his show-notes skill. He wants to see new outputs next to the old ones before deciding whether the changes helped.

The skill-creator skill in Anthropic's claude-plugins-official repository defines an iteration loop for this. Claude applies the improvements, then reruns all test cases into a new `iteration-<N+1>/` directory, including the baseline runs used for comparison. Next it launches the reviewer, `eval-viewer/generate_review.py`, with a flag pointing at the previous iteration:

```bash
--previous-workspace <workspace>/iteration-<N-1>
```

Here N is the iteration being displayed. From the second iteration on, the viewer shows last round's output and the user's earlier comments alongside the new results. Claude waits for the user to review and say they are done, then reads the new feedback, improves the skill again and repeats the cycle.